**Q: I keep bouncing between my artifact and the conversation just to fix tiny things, and it's getting old. A friend said Claude has a beta meant to cut down on that. Is she right?**

She is. The beta for asking Claude from inside an artifact, announced in Claude's changelog on November 30, 2026, was built for that situation. Anthropic described its purpose this way: you can ask Claude to change an artifact from inside it, "so small tweaks no longer mean switching back to the chat." You make the request while you stay in the artifact. At announcement the beta was reaching only some Pro, Max, and Ultra accounts, so yours may not have been included.